**Q: What auth flow do the Claude Office add-ins use when someone clicks "Connect" on a connector? We're deployed through Bedrock.**

They use the OAuth 2.0 authorization-code grant with PKCE, and the add-in runs it from the browser. In Claude for M365 on a third-party platform (Amazon Bedrock, Google Cloud Vertex AI, Microsoft Foundry, or an LLM gateway), a connector is a remote MCP server. The same flow applies to every server that shows a "Connect" button, whether your IT team listed it in the `mcp_servers` configuration key or set it up in the Enterprise Admin Console. Both the MCP server and its authorization server have to support that browser-based flow.